Priya maintains a small web framework and has two wishes for her GitHub repository. She wants Claude to answer when a teammate calls on it in a comment, and she also wants one job that starts by itself whenever a pull request arrives. She wonders which setting switches between the two.

Claude Code Action (`anthropics/claude-code-action@v1`) detects its mode automatically from the configuration, and the deciding factor is the `prompt` input, which holds the task instructions.

Without a `prompt`, the action runs in interactive mode and responds to @claude mentions. With a `prompt`, it runs in automation mode, also called agent mode, and executes immediately with no @claude mention required. Priya leaves `prompt` out of her comment workflow and adds it to the automatic one:

```yaml
- uses: anthropics/claude-code-action@v1
  with:
    prompt: "Review this PR for performance issues"
    anthropic_api_key: ${{ secrets.ANTHROPIC_API_KEY }}
```